# Recipe: a bash script that launches a Claude Opus agent

This recipe uses cURL with the Claude Managed Agents beta and assumes an environment, `env_abc123`, was created earlier.

**1. Define the headers once.** A bash array avoids retyping four `-H` flags. Every later call expands it as `"${HEADERS[@]}"`.

```bash
export ANTHROPIC_API_KEY="your-api-key"
HEADERS=(
  -H "Content-Type: application/json"
  -H "x-api-key: $ANTHROPIC_API_KEY"
  -H "anthropic-version: 2026-10-21"
  -H "anthropic-beta: managed-agents-2026-04-01"
)
```

**2. Create the agent.** This step must come before the session, because a session can only refer to an agent that exists. A name, a model and the built-in toolset are enough:

```bash
curl -X POST https://api.anthropic.com/v1/agents \
  "${HEADERS[@]}" \
  -d '{
    "name": "Coding Assistant",
    "model": "claude-opus-5-6",
    "tools": [
      {
        "type": "agent_toolset_20260401",
        "default_config": { "permission_policy": { "type": "auto" } },
        "configs": [
          { "name": "web_fetch", "enabled": false },
          { "name": "web_search", "enabled": false }
        ]
      }
    ]
  }'
```

Copy the returned ID, which has the form `agent_abc123`.

**3. Start the session.** Pass the agent, the environment and the `async_tools` setting:

```bash
curl -X POST https://api.anthropic.com/v1/sessions \
  "${HEADERS[@]}" \
  -d '{
    "agent": { "type": "agent", "id": "agent_abc123", "version": 1 },
    "environment_id": "env_abc123",
    "async_tools": { "type": "enabled" }
  }'
```

The response carries a session ID such as `sesn_abc123`.

**4. Plan for pauses.** Step 2 chose the `auto` permission policy, under which a tool call can stop and wait for your approval. Decide in advance who answers. If the script runs with nobody watching, it should reply `deny` to paused calls. Do not write a loop that replies `allow` to every one of them.